**Got a token from our identity provider. Now what?** *I'm building an internal service that calls our self-hosted Claude Managed Agents server. Ops says single sign-on is live, but my first attempt came back `401`.*

Put the OpenID Connect (OIDC) token in this header:

```
Authorization: Bearer <token>
```

Once single sign-on is configured, it works on any route that accepts the server API key, the shared key that the server takes by default.

A `401` means that the token failed one of the server's checks. To learn which, ask ops to find the server's log line containing `oidc token`, since that line states the reason. When a token does authenticate a request, the log shows `auth=oidc` along with the issuer's `name` and your subject (`sub=`).